A master's student has scored every assumption behind her project from 1 to 5 for risk, and the table looks alarming. She needs to know whether to press on or rethink the idea.

The Skill 9 Meta-Framework in the scientific-problem-selection skill of Anthropic's Bio-Research plugin names two red flags from risk assessment (Skill 2). Both send the researcher back to Skill 1, the ideation stage, with different instructions. If risk-5 assumptions are more than 2 years out, she returns to reframe the problem. If more than 3 assumptions are scored risk 4-5, she returns to simplify or change the approach.

So she checks the timing of anything scored 5, then counts the 4s and 5s. Four such assumptions would trip the second flag, while exactly three would not.